Pasting an address like `https://identity.anthropic.com/issuers/iss_...` into a browser won't open a page, and that is expected. Its purpose is to name your organization in each grant, the signed token behind workload authorization grants in Claude Managed Agents (a Claude API beta offered by request). However many `wag` credentials the organization creates, the address is the same for all of them. It comes back as the `issuer` field, inside the `auth` object of the credential creation response.